**Postmortem: a "short answers" toggle that discarded cached history on Claude Opus 5.5**

*Summary.* A support chat built on the Claude API added a toggle for brief replies. Each time someone switched it, the next request lost its prompt cache for the conversation.

*Cause.* The toggle rewrote the top-level `system` field. Prompt caching matches on the prefix, and `system` comes before the entire conversation history, so the altered text forced every cached turn to be re-processed without the cache.

*Fix.* The team stopped touching `system` and now appends the instruction to `messages[]` as a mid-conversation system message, an entry with `role: "system"`. Claude Opus 5.5 accepts it with no beta header on platforms that offer the feature. Since the entry sits after the history, the cached prefix survives. The same approach serves updated context or dynamically injected state.

```json
"system": [{"type": "text", "text": "<stable core>", "cache_control": {"type": "ephemeral"}}],
"messages": [
  ...history,
  {"role": "user", "content": "..."},
  {"role": "system", "content": "Terse mode enabled - keep responses under 40 words."}
]
```

The system block stays byte-identical from request to request, and the appended message carries text only.

*Follow-up found in testing.* Two draft code paths placed the message illegally. One ran when the toggle was set before the chat began and put the entry at `messages[0]`, which is not allowed; an initial prompt goes in top-level `system`. The other inserted it between two user messages. The request builder now enforces both sides of the rule:

- The preceding entry is a `user` message, or an `assistant` message ending in server-tool use.
- The system message is either last in `messages` or followed by an `assistant` turn.